The `/vendor-ai-review` skill in the ai-governance-legal plugin (anthropics/claude-for-legal) tells Claude to redline, meaning mark up proposed contract edits, at the smallest possible granularity. Its premise is that "A redline is a negotiation artifact, not a rewrite." Replacing a clause wholesale is aggressive, makes the counterparty re-read the entire clause, and throws away the parts of their drafting that were fine. Surgical edits signal specific asks and are faster to read, understand and accept.